The digest skill of Anthropic's Enterprise Search plugin includes instructions for the case where no sources are connected. Claude is told to explain that a digest needs at least one connected source and to send the user to their MCP settings. The message it supplies, in which `~~` marks a placeholder for a category of tool, is:

```
To generate a digest, you'll need at least one source connected.
Check your MCP settings to add ~~chat, ~~email, ~~cloud storage, or other tools.
```